**The `url` field of `compliance_api_accessed`**

`url` on the `compliance_api_accessed` activity, the log event auto-generated for each Claude Compliance API request, holds the full URL that was requested, query string included. One part is rewritten: a generated file's ID is replaced with this pattern.

```
claude_gen_file_redacted.{chat ID}.{hash}
```

The hash is the hex SHA-256 of the whole `claude_gen_file_` ID. When the hash, or both parts, cannot be read from the ID that was sent, they are left out of the placeholder.